The clinical-trial-protocol skill in Anthropic's life-sciences repository states a firm rule for baseline data in section 9.4.5: "NO statistical testing between arms". Comparisons of the intervention and control groups at baseline are descriptive only, and the table of baseline characteristics presents no p-values. The rationale the skill gives is that randomization ensures balance and that hypothesis testing at baseline is inappropriate.